**Q: I run a chemistry lab at a nonprofit research institute, not a university. Can I still apply for Anthropic's Claude Team plan for scientists?**

Yes. Anthropic opens applications for the Claude Team plan for scientists to principal investigators (PIs), or people in an equivalent role, at accredited universities and at nonprofit research institutes. The research has to fall within the natural sciences, mathematics, computer science, engineering, or related fields, and chemistry is one of the natural sciences. Three kinds of applicant are sent elsewhere: for-profit companies, contract research organizations, and industry R&D teams, all of which Anthropic directs to its Team and Enterprise plans. Being eligible to apply does not secure the discount, since the promotional pricing has limited availability and is not guaranteed.